In TypeScript, changing a tool result before Claude receives it requires only an in-place edit. The beta tool runner in Anthropic's TypeScript SDK caches the tool response it generates and later appends that response, along with the assistant message, without any `pushMessages` call. Mutations such as setting `cache_control` on a `tool_result` block are therefore carried along. After a `"tool_use"` stop, obtain the object from `await runner.generateToolResponse()`, and rule out string `content` before looping over blocks.

```typescript
for await (const message of runner) {
  if (message.stop_reason !== "tool_use") continue;
  const response = await runner.generateToolResponse();
  if (response && typeof response.content !== "string") {
    for (const block of response.content) {
      if (block.type === "tool_result") {
        block.cache_control = { type: "ephemeral" };
      }
    }
  }
}
```